**I set CloudTrail to my bucket's own region to audit Anthropic's access. Isn't that where the events live?**

Look in `us-east-2` instead. For an Amazon S3 bucket used as customer-owned storage with Enterprise Frontier Safeguards (EFS, in beta on Claude Platform), open **Event history** in AWS CloudTrail in `us-east-2`, even if the bucket itself is in another region. There, review the `AssumeRole` calls into the IAM roles that your setup created. Each should come from the Anthropic AWS account that your setup file named, which is `804820989669` in the Claude Console's setup files. Report any other caller to your Anthropic account team.